**Q: Which Claude models still exist but are on their way out? Doing a dependency audit.**

Search your code for two deprecated models, meaning models marked as retiring soon.

Claude Opus 4.5 retires on Jan 22, 2027. It can appear under its alias `claude-opus-4-5` or its full ID `claude-opus-4-5-20251101`, so look for both. The suggested replacement is `claude-opus-5-6`.

Claude Mythos Preview is also deprecated, with a retirement date still to be announced. It has no alias, only the ID `claude-mythos-preview`.

These statuses hold for the Claude API, Claude Platform on AWS, Claude Models on Google Cloud (Anthropic managed) and Microsoft Foundry. Amazon Bedrock and Claude Models on Google Cloud (Google managed) run their own schedules.